Which skills and connectors has a Claude Enterprise organization adopted, and how much use do classic projects and the new projects experience get? Those breakdowns sit alongside per-user daily activity and organization-level summaries of daily, weekly, and monthly active users, seat counts, and pending invites. Cost and usage reports form a fourth category, meant for usage-based Enterprise plans and limited to usage credits on seat-based plans. All four are offered by the Claude Enterprise Analytics API.